`prefix_mismatch_behavior` may be missing from a request, and then the preserved-thinking 400 (the rejection for history edited before a `thinking` block) might or might not occur. Five models are excepted from that uncertainty: Claude Opus 5.6, Claude Sonnet 5.6, Claude Fable 5.2, Claude Mythos 5.2 and Claude Mythos 5.1. For the remaining models on Bedrock and Vertex, the 400 applies to accounts and projects that first used Claude there on or after August 31, 2026. Earlier accounts and projects might or might not see it.